More than 500 rows in a contacts file triggers an extra check when importing into the TRES Finance address book. Claude is instructed to tell the user that a file this large will take a while to import, and to ask the user to confirm. The threshold and the instruction come from the `tres-import-contacts` skill, included in the TRES Finance plugin for Claude Code.